**`max_uses`, `max_tokens` and `caching` in Managed Agents**

`max_uses`, `max_tokens` and `caching` are three options that the advisor in Claude Managed Agents does not have. An advisor is a model that the agent consults during a session. In Managed Agents it is configured through the `advisor` member of the agent's `multiagent` block, written as `{"type": "enabled", "model": ...}`, and not through a tool definition. None of the three options belongs in that member, so an agent's advisor setup comes down to enabling the advisor and naming its model.